An immunology postdoc has just received a single-cell dataset in which every cell has both gene counts and counts for antibodies against surface markers. She wants a worked recipe for analyzing the two measurements together.

Anthropic's knowledge-work-plugins repository on GitHub has one. Its Bio-Research plugin, which can be used with Cowork or installed directly in Claude Code, contains a skill named scvi-tools. Among that skill's reference files is `bio-research/skills/scvi-tools/references/citeseq_totalvi.md`, which covers multi-modal analysis of CITE-seq data, meaning RNA plus surface proteins, using totalVI, a model in scvi-tools. The reference proceeds in numbered steps with Python code: loading the data, quality control, data preparation, training the model, extracting a latent representation and denoising protein expression, followed by normalized RNA expression, differential expression, visualization and cell type annotation.